A game developer reinstalls his laptop and tries to sign in to Claude Code through his studio's Console account, the way he always has. The sign-in fails:

```text
Claude Code has been disabled for your organization. Contact your organization administrator.
```

He suspects the fresh install, then learns that someone had been tidying up the Console recently. That is where the explanation lies. The message means an admin archived the Console organization's Claude Code workspace, the workspace that holds Claude Code's spend limits and other settings. With it archived, Claude Code can't create an API key for his Console sign-in.

Following the message, he should go to an administrator. The admin then has to contact Anthropic support at support.claude.com to have Claude Code turned back on.